Archiving an MCP tunnel in Claude Enterprise is permanent, and a tunnel client that points to an archived tunnel logs `invalid credential`. The fix is a new tunnel, created with the Helm setup or the Docker Compose setup. That same log message has another cause that needs outside help: your plan or compliance configuration rules out tunnels. Contact your Anthropic account team in that case.